**Worked example: uncapping and archiving a budgeted session**

The Claude Cookbook notebook "Budgets: cap what a session can spend", published July 23, 2026, follows one Claude Managed Agents session with the Python SDK (`anthropic>=0.121.0`, beta header `managed-agents-2026-04-01`). A session budget is an enforced cap on a session's list cost, its token cost at public list prices. In the notebook's run, a research agent (default model `claude-sonnet-5-5`) paused at a $0.10 cap, resumed after a raise to $5.00, and finished at $1.83. Two steps close the walkthrough. In the code, `client` is an `anthropic.Anthropic()` instance, `session` is the budgeted session and `env` is its environment.

**Step 1: remove the budget.** Passing `budget=None` to `sessions.update` clears the cap.

```python
BETAS = ["managed-agents-2026-04-01"]

uncapped = client.beta.sessions.update(session.id, budget=None, betas=BETAS)
print("budget:", uncapped.budget)
```

The output is `budget: None`, and the session is uncapped from this call onward. This step has no reverse. A budget can be attached only at session creation, so a session that has lost its budget has no way to receive another. In the notebook the agent had already finished its brief when the cap was removed.

**Step 2: clean up.** The notebook waits until the session is idle, then archives the session, then archives the environment.

```python
from utilities import wait_for_idle_status

wait_for_idle_status(client, session.id)
client.beta.sessions.archive(session.id, betas=BETAS)
client.beta.environments.archive(env.id, betas=BETAS)
print("archived")
```

The `wait_for_idle_status` function is a helper that the notebook imports from `utilities`. The two archive calls are SDK methods, `client.beta.sessions.archive` and `client.beta.environments.archive`, and each takes the resource ID and the `betas` list.